A company that carries no debt has a WACC (weighted average cost of capital) equal to its cost of equity. A company holding more cash than debt is handled differently: its net debt comes out negative, which can make the debt weight negative, and the WACC computation adjusts to reflect that. Claude is told about both situations in the cost of capital step of dcf-model, the discounted cash flow skill that Anthropic publishes in the model-builder plugin of the anthropics/financial-services repository.